**Tool use and the computer use tool, side by side**

Tool use and the computer use tool both extend the Claude Messages API beyond a conversation, and they aim at different targets.

| Feature | What it reaches |
| --- | --- |
| Tool use | External services and APIs, called through tools that the developer gives Claude |
| Computer use tool | Desktop computer environments, which it controls |

A task that comes down to calling a service points to tool use, while a task that means operating a desktop points to the computer use tool.